**Removing and renaming items with the beta Messages API memory tool**

Both files and directories can be removed or renamed with the memory tool in the Claude Platform's beta Messages API. Removal needs one string, `path`, pointing at the item. Renaming needs two strings: the current location in `old_path` and the new one in `new_path`. The first operation uses the command value `"delete"` and the type `BetaMemoryTool20250818DeleteCommand`; the second uses `"rename"` and `BetaMemoryTool20250818RenameCommand`.

```
command: "delete"
path: string

command: "rename"
new_path: string
old_path: string
```